**When `ultrathink` can't raise effort**

`ultrathink`, the Claude Code keyword for deeper reasoning on one turn, cannot lift a turn to `xhigh` effort in every setup. One case is running a version before Claude Code v2.1.347 on Amazon Bedrock, Google Cloud's Agent Platform, or a Claude apps gateway. The workaround there is to set the effort level to `xhigh` yourself, for example at launch for a single session:

```bash
claude --effort xhigh
```